**Q: Code review question. A teammate says the `'timeout'` request option in our PHP Claude API client is dead config and wants to remove it. Is he right, and what should replace it?**

He's right. The Claude API PHP SDK doesn't enforce the `'timeout'` option, so setting only that key has no effect on your calls. The limit has to live on the HTTP client that the SDK sends requests through. Build a `GuzzleHttp\Client` with its own `timeout`, given in seconds, and hand it over as the `'transporter'` in `requestOptions:`:

```php
use Anthropic\Client;
use GuzzleHttp\Client as GuzzleClient;

$client = new Client(requestOptions: [
    'transporter' => new GuzzleClient(['timeout' => 5.0]),  // seconds
    'maxRetries' => 2,  // the default
]);
```

The limit applies to each attempt. An attempt that times out is retried, so one call can take longer than five seconds overall.